`client.organization.retrieve()` is the Anthropic Python SDK method that fetches organization information. It accepts no arguments, so there is no organization ID to pass in. The method calls GET /v1/organizations/me, and the value it returns has the type `OrganizationInfo`. In the example below, `client` stands for the SDK client object.

```python
org = client.organization.retrieve()
```